A statistical programmer is asked to build the table that shows whether two groups of patients looked alike before treatment began. In the clinical-trial-protocol skill from Anthropic's life-sciences repository, this is Table 1, Baseline Characteristics by Treatment Arm, in section 9.4.5. Its purpose is to demonstrate the comparability of treatment groups at baseline. It uses the intent-to-treat (ITT) population, meaning all randomized participants analyzed as assigned. The rows cover demographics, disease characteristics, prior treatments, baseline efficacy measures and baseline laboratory values. There are three columns: Intervention Arm, Control Arm and Total. Continuous variables such as age appear as mean ± SD and median (range), and categorical variables such as sex appear as n (%).